**We run self-hosted environments. Why does the creation event show almost nothing, when our cloud environments come with network and script details?**

That difference is part of the schema. In environment activities from the Compliance API (`GET /v1/compliance/activities`), only the `anthropic_cloud` config, which describes an environment hosted by Anthropic, summarizes settings. It covers the networking mode, the size of the host allowlist, the init script's size and SHA-256 digest, and how many environment variables and packages are set.

A self-hosted environment has the config type `byoc`, and its config lists nothing beyond `type`:

```json
{ "type": "byoc" }
```

The same holds for `bridge`, the type for a machine the customer runs, such as a laptop. For these two, the config tells you the kind of environment and none of its settings.